A product counsel hears that a location sharing feature is on the roadmap and wonders whether it calls for a formal privacy write-up at all. She runs a command from Anthropic's claude-for-legal privacy-legal plugin:

```
/privacy-legal:pia-generation "Location sharing feature"
```

Step 0 of the pia-generation skill asks whether a Privacy Impact Assessment (PIA) is needed, and it looks in two places. First, Claude is told to check the trigger criteria in the plugin's config CLAUDE.md, which are the team's house answer. Second, it is told to research the currently operative mandatory-assessment triggers for each regime in the team's regulatory footprint. The skill names GDPR/UK GDPR DPIA triggers, CCPA/CPRA risk-assessment triggers, other US state data-protection assessment triggers, and sectoral regimes. Both checks matter because a team's house trigger may not match the regulatory ones.